**Where does `managedMcpServers` go? Does it have to be a file on every laptop?**

A file is only one option. `managedMcpServers` is the Claude Code setting (v2.1.259 or later) that gives all users a list of remote MCP servers while they keep their own, and it belongs in a managed settings source. You can choose among:

- server-managed settings
- a Claude apps gateway policy
- an MDM profile or registry policy
- `managed-settings.json`

It has to be a source that administrators control. Claude Code ignores the key in user, project, and local settings files and in the per-user Windows registry (HKCU). With more than one admin source in use, Claude Code by default takes servers from just one, chosen by rank, unless you merge the sources.